**Rate limit updates and plugin settings in Claude Code 2.1.45**

Utilization, reset times and overage information can reach SDK consumers as rate limit status updates, starting with Claude Code 2.1.45. The two SDK types added for this purpose are `SDKRateLimitInfo` and `SDKRateLimitEvent`. A separate change in that version concerns `--add-dir` directories: Claude Code can read two settings from them, `enabledPlugins` and `extraKnownMarketplaces`.